Failing verifications, stale branches, old versions, consumer tests that need updating and a PactFlow workspace due for a health audit are all maintenance jobs, and the Swagger Contract Testing plugin from the Claude marketplace assigns them to its pact-maintainer agent. A different need arises when a programming language has no Pact implementation yet. Building a Pact client library from scratch, in any language, is the role of the plugin's pact-implementor agent.